Before a plant's rates are stored as confirmed, the user sees them one time and says yes. They are obtained by asking, and the confirmed values go into the plant profile unless they are set in the environment. This handling applies to the Commercial rates group, number 10 of ten in the interview that the `onboarding` skill of the Claude for Manufacturing plugin runs.